**Questions and answers on Rakuten's approach to AI agents, as described for Code with Claude**

*What does Rakuten say limits results: the model or the work?*
Rakuten points to the work. The description of its Code with Claude session on "AI-nization" states that the structure of work, rather than the intelligence of the model, sets the ceiling, and it lists the reason for this as one of the session's topics. This is Rakuten's own view.

*Does model evaluation still have a place in the session?*
It does. Alongside the argument about work structure, the session is described as covering the way Rakuten evaluates models, and the stated aim of that evaluation is to maximize business value.

*Which two dimensions does Rakuten use to value an AI agent?*
One dimension concerns the agent itself and the other concerns the people it reaches. In the company's words, they are "how autonomously an agent can run, and how broadly it can empower people across our business."

*What is said about memory?*
The description lists, as a further topic, how Rakuten turns AI memory into a corporate asset.

*Is the session limited to successes?*
No. It is described as sharing challenges as well as wins from Rakuten's experience of driving AI-nization, the word used for its company-wide AI effort.

*What kind of evidence does it promise?*
The description closes with the line "With real examples from production."